**Findings and questions instead of a verdict**

A green light that a non-lawyer cannot be sure of is less useful than a set of findings plus questions to raise before signing. That is the stated reasoning for replacing verdicts such as "GREEN — sign it" with research meant for an attorney to review. Non-lawyers lose no features under this approach and can still research, review, draft and track. Claude is instructed to explain the arrangement a single time during setup, not on each output, by the cold-start-interview skill of the corporate-legal plugin in Anthropic's anthropics/claude-for-legal repository.